`client.messages.create` is the Python SDK call for a computer use request to Claude Opus 5.6 on the Claude API. It replaces the `client.beta.messages.create` call used on Claude Opus 5, which passed `betas=["computer-use-2025-11-24"]` and a `computer_20251124` tool with a name and display dimensions. The new form needs no beta header, and its tool entry has neither a `name` nor a display size:

```python
client.messages.create(
    model="claude-opus-5-6",
    max_tokens=4096,
    tools=[{"type": "computer_toolset_20260801"}],
    messages=[{"role": "user", "content": "Open the display settings."}],
)
```